**Artwork counts as branding too**

For a browser-based coding bootcamp, a designer wants the practice console to feel like a professional tool. Her mockup opens with a banner drawn in text characters and copied from Claude Code, and its panels are styled to look the same. The product name appears nowhere in it, so she assumes it is safe.

The console's assistant is built on Claude Managed Agents, a beta feature, and its branding guidelines cover visuals as well as names. Claude Code-branded ASCII art (pictures made of text characters) is not allowed, and neither are visual elements that mimic Claude Code. The copied banner and the lookalike panels both have to go.

A banner showing the bootcamp's own logo fits the expectation that a product maintains its own branding. If the team wants to reference Claude, allowed wording such as "Claude Agent" does that in text.